Kenji maintains an open-source library in his spare time. He asks Claude Code for a new request handler, then spends three more messages steering it: remove the package it added, restyle the code to match the rest, get the test suite passing again.

All three requirements were in his head from the start. With Claude Code, saying what "done" looks like in the first prompt is more efficient than several rounds of revision. These acceptance criteria are the conditions the finished work must meet, such as "tests pass," "matches the style of the other handlers" or "no new dependencies." Kenji's next request carries them up front:

```text
Add a handler for deleting comments. Done means tests pass, it matches the style of the other handlers, and there are no new dependencies.
```